**Claude Security: fix tracking and automatic reopening**

Claude Security, as updated by Anthropic on October 21, 2026, checks its open findings (vulnerabilities it has reported) against the code that changed and marks a finding fixed when the fix lands. It does this whether the team fixed the issue in Claude Code or in a separate process. If Claude Security finds the same issue again later, the finding reopens automatically.